Wrapping the Claude client in a custom class was how a ferry-timetable assistant got a workspace ID onto every request, since its API key isn't tied to one workspace. Each new SDK method that the app uses means another wrapper method to write in PHP.

The Claude API PHP SDK accepts middleware for this job. A middleware is a function with the signature `function (RequestInterface $request, callable $next): ResponseInterface`, both interfaces coming from `Psr\Http\Message`. It may alter the request and then returns `$next($request)`. The `'middleware'` option takes an array, even for a single entry:

```php
use Anthropic\Client;
use Psr\Http\Message\RequestInterface;
use Psr\Http\Message\ResponseInterface;

$workspaceMiddleware = function (RequestInterface $request, callable $next): ResponseInterface {
    if (!$request->hasHeader('anthropic-workspace-id')) {
        $request = $request->withHeader('anthropic-workspace-id', 'wrkspc_...');
    }

    return $next($request);
};

$client = new Client(requestOptions: ['middleware' => [$workspaceMiddleware]]);
```

The `hasHeader()` check adds the header only to requests that lack one. Replace `wrkspc_...` with the real workspace ID.